**Decision guide: is Abo Fles Pane a fit?**

Three checks help in deciding whether to add Abo Fles Pane, a plugin in the Claude marketplace. The capabilities below are those claimed in its marketplace listing.

**1. Check the dependency.** Abo Fles Pane is the companion of a separate plugin, Abo Fles, and requires it. Someone without the Abo Fles plugin cannot use Abo Fles Pane by itself. For someone who has it, the companion places a pane for Abo Fles next to the chat.

**2. Match the need to what the pane offers.** Each common question lines up with one item in the listing:

- "What is my next step?" The pane shows what to do next.
- "Is anything in progress?" It shows what is running.
- "Where did I stop?" It shows where the user left off.
- "What did the agents cost?" It shows what every agent cost.
- "How do I stand against the limit?" It shows the user's part of the weekly limit.
- "How do I change a setting?" It provides an editor for every setting.

**3. Look at what the plugin contains.** One component is named under "What's included": `register.tsx`, labeled as a hook. No other component is listed there.

When the Abo Fles plugin is in place and one of those needs applies, the listing page carries an "Add to Claude" link, which opens in a new tab.